**Baggage questions at the departure gate**

Gate agents at a long-haul airline keep answering the same things: bag allowances, connection times, seat changes. The airline's app team plans a Claude-powered question box and wonders whether a product that answers typed questions can still count as restricted.

It can. Claude Platform classifies offerings as promptable or non-promptable by what end customers can do, and an airline support assistant is one of its non-promptable examples, with limited output as the reason. Passengers ask in their own words, and three limits apply. Answers are drawn only from the airline's flight data, its policies, and the passenger's bookings. Each answer is checked against those sources before display. Other requests are declined.

So "Is my second bag included on Friday's booking?" gets a checked answer, while a request for a birthday poem is turned down.